**Questions and Answers: What Anthropic's Finance and Legal Teams Gave Claude Cowork to Work With**

*How did Anthropic's finance and strategy team choose its first skills?*
It took the four queries that it kept re-running and encoded them as Claude Cowork skills.

*What does each of the four do?*
The insight agent answers ad-hoc questions. The financial statements skill produces standard reports. The variance analysis skill explains a delta, meaning a change in a figure, where simply flagging it would leave the cause unstated. The dashboard builder generates an interactive HTML dashboard from a description of what someone wants to see.

*Can people outside Anthropic see the Legal plugin?*
Yes. It is open-source on GitHub alongside the other knowledge-work plugins. Anthropic explains that there is nothing proprietary about it and sums it up this way: "It's system instructions, not case law."

*Is the public Legal plugin identical to what Anthropic's lawyers run?*
No. Anthropic says the plugin is generic out of the box and gets good when customized. The version Anthropic Legal runs internally carries the team's playbooks, its risk frameworks and what the team calls the Legal Constitution.

*Did the legal team use Claude to study its own workload?*
It did. The team pointed Claude at 742 Jira tickets, which made up the full legal intake backlog, and asked what the work actually looked like.

*What changed after that analysis?*
According to Anthropic, the team reshaped how it structures intake. The analysis covered which categories of request can be templated, which need a human from the start, and where and why the queue was backing up.